# Review notes: a Claude Code skill that sets its own model

**Change under review:** A team skill for Claude Code sets its `model` value to Sonnet 5.5. The team's sessions usually run on Opus 5.5, and the skill is invoked late in long conversations.

**Comment 1: the invocation is a model switch.** When a skill's or command's `model` value applies and doesn't match the session's current model, Claude Code treats that turn as a switch. The request reads the whole conversation history with no hits in the prompt cache, which is where the API keeps content it already processed. The session model resumes on the user's next prompt.

**Comment 2: identical text doesn't help.** Caches are per model. What Opus 5.5 cached can't be used by Sonnet 5.5, exactly as when someone switches by hand with `/model` and the unchanged history is read again without cache hits.

**Suggested fix:** If the skill's work suits a subagent, set `context: fork`. The `model` value then goes to a subagent, which has its own cache.

**Comment 3: account for the other switches.** The team should know two more features that change models and so start a fresh cache on the next request. `opusplan` can move between Opus and Sonnet when plan mode is toggled. Automatic model fallback moves the session to a fallback model after a flagged request.

**Comment 4: the confirmation prompt is conditional.** The author assumed that `/model` always warns first. At the terminal, Claude Code asks for confirmation only while the cache is still warm (not yet expired) and the chosen model didn't produce the last response. A PreModelSwitch hook can require that confirmation or skip it, depending on what the team prefers.